Wanting a transcript to share with his team, Marcus pipes the output of the demo in Anthropic's Agent SDK workshop (anthropics/agent-sdk-workshop) into a text file. When he opens it, the text is littered with sequences like `\033[96m`, and he begins removing them with find and replace.

Those sequences are ANSI color codes. They appear as literal characters when output is piped to a file, or when the terminal doesn't support ANSI colors. The workshop's remedy is the `NO_COLOR` environment variable, set to `1` before running:

```bash
NO_COLOR=1 ./workshop demo
```

The same setting covers both cases, so a colleague whose terminal shows the garbage directly on screen can launch the demo with that identical command.